**Q: Beyond leads and calendars, does Blank Metal use Claude Cowork anywhere else in selling?**

Chief Revenue Officer Elli Rader named three more uses in her Q&A with Anthropic. One is generating proposals and statements of work (SOWs), where what used to be a multi-hour drafting process is now a structured first draft in minutes. Another is competitive research on prospects, which gets pulled together before calls so that the Blank Metal team walks in prepared. The third comes after a call, when the conversation is analyzed by a meeting processor skill.